A partner at an accounting practice is comfortable with an assistant reading client books, but she does not want entries changed without a person agreeing first. She asks how changes are handled when her staff use Claude with Breezing, the crypto accounting software.

According to the Breezing listing in the Claude marketplace, every tool in the Breezing connector that changes data is flagged, so Claude asks the user to confirm before it writes. The flag on the tool is what leads to the confirmation request. A staff member who asks for a change to the books therefore gets a chance to approve it before it is written. The listing describes a second control as well: the Breezing API key that grants access carries read or write permission per company.